**System messages inside `messages[]` as a cache escape hatch**

A system message placed in `messages[]`, after the cached prefix, lets a Claude API conversation change tools, instructions or `effort` without invalidating the prompt cache. The three uses are gated separately. Instruction changes use `{"role": "system", "content": "..."}` with no beta header. Tool changes use `tool_addition` / `tool_removal` blocks behind `mid-conversation-tool-changes-2026-07-01` or `inline-tools-2026-09-15`. Both work on Claude Opus 4.8, 5, 5.5 and 5.6, Claude Fable and Claude Mythos 5, 5.1 and 5.2, Claude Sonnet 5.5 and 5.6, and Claude Haiku 5.5. Effort changes need `mid-conversation-output-config-2026-07-01` and cover fewer models.